**Q: A colleague told me the corporate-legal tabular-review skill has each contract read in full instead of pulling retrieved snippets. Is that actually how it's set up?**

Your colleague is right. In the fan-out step (Step 3) of the tabular-review skill in Anthropic's claude-for-legal repository, one sub-agent runs per document, in parallel. Each sub-agent is told to read the entire document, in the skill's words "not a RAG chunk — the whole thing." It then finds the relevant provision for each column of the schema. Finally it returns a structured row that holds, for each column, the typed answer, the cell's state, the supporting quote and where that quote lives:

```
{value, state, quote, location}
```